**Hi! First time setting up Claude's Code Review. I flipped a toggle, confirmed, and then nothing else popped up. Did I break something?**

Probably not. Setup begins in Organization settings > Claude Ship on claude.ai, where you turn on the switch under Review and then click Turn on in the "Turn on Code review" dialog. What comes next depends on your organization. When the Claude GitHub App is already linked, or repositories have already been added, there are no further dialogs and Code Review is on at that point. From there you can add more repositories, then open a test pull request that's ready for review to confirm that a review runs.